**Start, Build, or Scale tier: is a fast mode limit already in place?**

An organization in the Start, Build, or Scale usage tier got a default fast mode rate limit for one model on October 15, 2026, with no access request needed any longer. Customers of Claude in Microsoft Foundry whose deployments are hosted on Azure could use fast mode with that model from the same date. The model was Claude Opus 5.5, whose fast mode left research preview that day.